**All our internet traffic goes through a forward proxy with connection timeouts and size caps. Can the Claude Enterprise MCP tunnel stack work behind it?**

It can, with some requests to your network team. The tunnel stack supports a forward proxy, and only its connections to Anthropic go through it, so ask the team to allow those: `elm.relay.anthropic.com` and `maple.relay.anthropic.com` for the tunnel client, and `api.anthropic.com` for the setup component. Then ask for no time limit and no size limit on the tunnel client's connections. Those connections are long-lived, and closing one ends the calls that are running on it. These two requests hold for any forward proxy, whether or not it intercepts TLS.